**Q: Hi all! I redact long paths from old tool calls and shrink earlier screenshots to keep requests small. The chat text stays untouched, so Claude Haiku 5.5's reasoning survives, I hope?**

It doesn't survive those changes. Claude Haiku 5.5 has preserved thinking, so the Claude API checks each replayed `thinking` block against everything sent before it, and that covers more than chat text. Altered `tool_use.input` values count as an edit, altered tool-result text counts, and altered image bytes count. The check ignores only a specific list of differences, such as key order and `cache_control` markers, and anything off that list is an edit. The reasoning after the edit point is then lost (`drop_block`), or the request fails (`error`). Resend those turns as originally sent.